A platform engineer lists the sandbox objects in her Kubernetes namespace and wants to know which one belongs to a given session. The names look like session ids that were altered and given a hex tail.

These names come from `cma-dispatcher` in anthropics/anthropic-cli, which gives each session of a CMA environment its own sandbox pod through Kubernetes Agent Sandbox. It builds the name of a session's handle, the object it creates for the session, from the session id. The id is lowercased, each run of non-alphanumeric characters becomes `-`, and the result is cut so that twelve hex digits of `sha256(session id)` still fit within a 63-character label.

Which object carries the name depends on `-claim-mode`. With `sandbox_claim`, the SandboxClaim has it. With `direct`, where no claim is created, it names the Sandbox itself.